**Q: Where do I apply for Enterprise Frontier Safeguards, and how long until I hear back?**

You apply in the Verification Portal, which is Anthropic's site for applying to programs. That route holds for three platforms: Claude Platform, Claude Platform on AWS, and Claude Models on Google Cloud (Anthropic managed).

Plan for a wait, because review can take several weeks. Before you invest the effort, consider whether your company fits the program: Enterprise Frontier Safeguards (EFS), which is in beta, is meant for established organizations that Anthropic is able to verify from public records.